**How to schedule a daily Slack summary with Claude Tag**

*Exact wording to get a weekday morning summary in a channel?*

Post this message in the Slack channel you want summarized, provided Claude is in it:

```text
@Claude every weekday at 9am, post a summary of open threads in this channel and anything that looks like it's waiting on someone.
```

That one message is enough for Claude Tag to set up the rollup. It states the schedule (each weekday at 9am), the scope (open threads in this channel), and a request to flag anything that appears to be waiting on a person. The rollup runs on Slack history, so no connections are needed, and you can list or cancel the scheduled work later.